All a subtitle-translation plugin's maintainer wants is something to read over lunch. His Claude API calls are slow, but he isn't ready for anyone to touch the code, run tests or draft a plan.

`/claude-api latency-optimize` gives a narrow answer when asked narrowly. If he writes "links are all I need", it returns documentation links for the levers (ways to shorten the wait) that fit his plugin, a few words each, with the Reduce Latency page first. Any page that doesn't load is left out. If he writes "just list the levers", it returns the options that suit his workload, usually a handful, one line each with what the option risks.

Either way, the reply stops there. It contains no assumptions block, no questions, no edits, no runs, no plan and no closing offer.